**Checking an agent after a model swap or prompt rewrite**

Swapping in a new model or rewriting a prompt raises the question of whether a coding agent still works to the standard it met before. A suite of checks that runs on each change to the agent's configuration answers it, although some teams may choose, depending on their use case, an offline run on a fixed cadence. Anthropic's AI-native SDLC playbook (August 21, 2026) calls such a suite evals and treats it as the counterpart, in an AI-native software development lifecycle, of stage-gate QA.